**How to protect agent configurations**

Configuration files control how an AI agent behaves, and Anthropic's "Zero Trust for AI agents" guide warns that this makes them attractive targets. Attackers who cannot manipulate inputs directly go after configurations instead. With file system access, they can disable security controls, grant excessive permissions, or alter agent instructions. Integrity protections keep configurations trustworthy, and recovery capabilities restore known-good states when attacks succeed.

The steps below follow the guide's three tiers for configuration integrity, each of which builds on the previous one.

**Foundation: version-controlled agent configurations**
1. Store configurations in a version control system.
2. Require review for configuration changes.
3. Maintain a history of all changes.

**Enterprise: signed configurations with deployment verification**

4. Cryptographically sign approved configurations.
5. Verify signatures before deployment.
6. Reject any configuration that is unsigned or invalidly signed.

**Advanced: immutable infrastructure with attestation**

7. Deploy agents as immutable images.
8. Verify image integrity through attestation before execution.
9. Replace running agents rather than modifying them.

The guide counts configuration integrity among the more straightforward controls to implement, because most organizations already have the building blocks. Version control, code review and CI/CD pipelines apply to agent configurations the same way they apply to application code. The same rigor is required as well, since a modified configuration can be just as damaging as a code vulnerability but is often easier to exploit.